For a trivia-night question generator on the Claude API, the developer wants a per-event cost report. His old code made two calls when a request was declined, one to `claude-opus-5-5` and one to a second model, and he logged each reply in its own row. He is moving to server-side fallback and wonders where the second row will come from.

With server-side fallback on Claude Platform, a single response reports each attempt. The declined attempt and the retry both appear there, so his logger should create one row per attempt rather than one per response.

The pricing logic stays the same. The retry is a separate charge at the fallback model's prices, added to any charge for the refusal. Whether the refusal itself is billed depends on its timing and its category.